A team building a writing app on Claude has two features in mind. One is a blank box where users type any request. The other is a button that turns a pasted article into a fixed three-line digest. During launch planning, someone asks whether the two count as the same kind of product on Claude Platform.

Claude Platform sorts offerings into two classes. A promptable offering lets your own customers, called end customers, give Claude open-ended instructions and receive open-ended output. The blank box fits that description. A non-promptable offering reliably limits the instructions, the output, or both. The digest button can fit there, because the team writes the instructions and users only supply content.

The word "reliably" carries weight: a limit counts only when the product enforces it.